A customer's own bucket, and any key that goes with it, should be kept by the customer when a platform on Claude Platform deletes the user profile of an Enterprise Frontier Safeguards (EFS) customer. Anthropic's access to both should be kept too. Before the customer removes that access, the platform talks to its Anthropic account team.